A company may want Claude to follow its brand guidelines, work with its financial models or apply its internal workflows and best practices. Pre-built Skills from Anthropic, such as `xlsx` or `pdf`, are not defined by the company, so it can package this organizational knowledge itself as instructions, code and resources for Claude. User-defined packages of this kind are the custom type of Claude Skills.